Can a .NET project built around Microsoft.Extensions.AI talk to Claude and still have functions invoked? It can. Anthropic's official SDK for C# integrates with that library's chat abstraction, and function invocation is part of what the integration supports. The interface to look for is `IChatClient`, which belongs to Microsoft.Extensions.AI and is supported by the Claude API's C# SDK.